**"Stop using Sign in with Google" for the Claude Console**

"Stop using Sign in with Google" is the button that unlinks a Google account from the Claude Console. It is meant for people who previously authenticated with "Continue with Google." To reach it, locate "Claude by Anthropic" in the list and click on it, then click "See details." After clicking the button, you use only the emailed login link to access the Console.